**How keyboard focus moves through the Claude Slides editor**

Claude Slides, the presentation template for Claude artifacts, splits its editor into five areas: the toolbar at the top, the slide being edited, a formatting toolbar that floats over the current selection, the list of slide thumbnails, and the properties panel. F6 steps forward through these areas and Shift+F6 steps backward. Cmd+F6 (Ctrl+F6 on Windows) can replace F6, with or without Shift. Every area remembers your last position in it. F6 is paused while a menu, pop-up, or dialog is open, and during a presentation.

The slide area is nested. The whole slide counts as one Tab stop, and its objects sit inside it. Return (Enter on Windows) goes in, after which Tab and Shift+Tab move among the objects without ever leaving the slide, and Home and End reach the first and last. A group holds its own objects the same way: Return enters it and Shift+Return (Shift+Enter on Windows) climbs one level. Escape goes back out to the slide.

Text is one step deeper. Return on a text box starts editing with the cursor at the end of the text, and Escape or Tab finishes while keeping the change. Tables use Tab and Return to move between cells, so they are finished with Escape or Cmd+Return (Ctrl+Enter on Windows).

From a selected free-standing object, meaning one the slide's layout doesn't position, F6 leads to its formatting toolbar. The Left and Right arrows move between buttons there, Home and End go to the first and last, Return or Space uses a button, and Tab or Escape returns to the object.